**An exception inside a tool should not end the Claude conversation**

Picture a self-written agent loop on the Claude API in which a calendar tool raises an error because the date is malformed or the guest list is too long. Letting that error propagate crashes the program. The better move is to pass the error message back as the call's outcome and keep the loop going. The message travels in a `tool_result` block, which answers Claude's `tool_use` request, and the block is labeled as a failure by adding `is_error: true`.